**400 on enabling a Claude API key, and the error mentions "workspace". Is that the org-wide cap?**

It's a different one. The error code `workspace_api_key_limit_exceeded` means that the workspace has reached its limit of active API keys. The Claude API's Enable API Key endpoint (`POST /v1/organizations/api_keys/{api_key_id}/enable`), which turns a disabled key back on and sets its `status` to `active`, returns it with HTTP status 400. You'll find the code in the response body under `error.details.error_code`.

The organization-level case has its own code, `org_api_key_limit_exceeded`, for when the organization has reached its limit of active keys. Because both use status 400, the error code is what shows whether the workspace or the organization is at its limit.